**Can I edit an org invite after creating it? I'm looking for `invites.update` in Anthropic's TypeScript SDK and autocomplete shows nothing.**

Autocomplete is right: the beta resource `client.beta.organization.invites` has no `update` method. For an invite that already exists, you have two calls that work by ID. `retrieve(inviteID)` sends GET /v1/organizations/invites/{invite_id} and returns a `BetaOrganizationInvite`. `delete(inviteID)` sends DELETE to the same path and returns an `InviteDeleteResponse`.

```ts
const invite = await client.beta.organization.invites.retrieve(inviteID);
const result = await client.beta.organization.invites.delete(inviteID);
```

Each of these takes only the invite ID, with no params object. That differs from a call like `client.beta.organization.serviceAccounts.retrieve(serviceAccountID, { ...params })`. The remaining invite methods are `create({ ...params })` and `list({ ...params })`.